**When to record a customer's link state as unknown**

"Unknown" is a state that a product needs alongside linked and unlinked when it tracks Linked billing customers in the Claude Platform OAuth beta. A scheduled job that checks every customer with `GET /v1/user_profiles/{id}`, for example, should assign it whenever the status is `null` or has a `type` that the job wasn't written to handle. The field to which this rule applies is `connection_status`.